**Post-restore on self-hosted Claude Managed Agents: syntax to kill one worker key and issue another?**

Both are `cma-server-admin` subcommands that act on environment keys, which workers authenticate with. To revoke a key, pass the environment ID as `-env` and the key's ID as `-key-id`:

```bash
echo "$ANTHROPIC_API_KEY" | ./cma-server-admin revoke-key \
  -base-url http://127.0.0.1:8400 -env env_01595EKxaaTTGwwY3kyXdtbs \
  -key-id etok_01AbCdEfGhIjKlMnOpQrStUv -key-file -
```

To create a key for your own workers:

```bash
echo "$ANTHROPIC_API_KEY" | ./cma-server-admin mint-key \
  -base-url http://127.0.0.1:8400 -env env_01595EKxaaTTGwwY3kyXdtbs -key-file -
```

Substitute your own IDs. After a database restore, run `revoke-key` for every key that you had revoked since the backup, and run `mint-key` when a key that you created for your own workers is missing.